Building a coding helper on the Claude API usually involves one instruction for the whole request and a separate user question, such as "How do I read a JSON file?". In the Anthropic Python SDK the question belongs in `messages`. The instruction, called the system prompt, gets a keyword argument of its own next to `model` and `max_tokens` in `client.messages.create`. That top-level argument is `system`:

```python
client.messages.create(model="claude-opus-5-6", max_tokens=16000, system="You are a helpful coding assistant. Always provide examples in Python.", messages=[{"role": "user", "content": "How do I read a JSON file?"}])
```